**My config file stores lifetimes in hours, like 0.5 or 36. What do I need to know before converting them into an expiry for Claude uploads?**

The Claude Files API takes the lifetime through the upload parameter `expires_in_seconds`, and three rules apply. The value must be a whole number of seconds, it must lie between 3,600 (1 hour) and 7,776,000 (90 days), and it's counted from the upload.

Your 0.5 hours equals 1,800 seconds, which falls below the 3,600 minimum. Thirty-six hours equals 129,600 seconds and is within range. In Python with SDK 0.124.0 or later:

```python
from pathlib import Path

draft = client.files.upload(
    file=Path("draft.pdf"),
    expires_in_seconds=129600,
)
```

Choose the value carefully, because it can't be changed later and a message that references an expired file fails. Expiry also isn't a guaranteed-deletion control.